A freelance contractor is finishing a React Native app for a yoga studio whose instructors lead live classes over Zoom. He already has the instructor's name and the meeting number on hand, and he wonders whether those two values are enough for the instructor to open the class as its host.

They are not. The Zoom plugin in Anthropic's knowledge-work-plugins repository notes, in its React Native start-meeting example, that the wrapper's validation requires `zoomAccessToken` when a meeting is started as host. The wrapper here is the `@zoom/meetingsdk-react-native` package, and the token that goes in this field is a ZAK:

```tsx
await zoom.startMeeting({
  userName: 'host-name',
  meetingNumber: '123456789',
  zoomAccessToken: '<ZAK>',
});
```

In this call `zoom` comes from `useZoom()`, and `'<ZAK>'` marks the place where his app puts the actual token.